Founders and executives who want to build credibility through published ideas need content that carries their own thinking, and Anthropic's case study on one startup argues that generic output is worse for them than no output at all. That startup treats the thinking, not the act of writing, as the part worth capturing. It extracts a leader's ideas and renders them across channels using the Claude Platform. The company is Pressmaster (Pressmaster.ai), a software business located in North America.